Mei, an in-house lawyer, notices that a draft review relied on a default position that her team doesn't hold. She wants to correct it for good, and she worries that the next update will erase the change.

The Product Counsel Plugin in Anthropic's claude-for-legal repository keeps its configuration, called the practice profile, in one file:

```
~/.claude/plugins/config/claude-for-legal/product-legal/CLAUDE.md
```

That file survives plugin updates, so her correction stays in place. The profile also isn't static; it improves as the plugin is used. The plugin's skills say when an output used a default that should be tuned, which shows Mei where to adjust.

She has three ways to make the change. She can re-run setup with `/product-legal:cold-start-interview`, edit the file directly, or tell a skill to record a new position.